**Which repositories should require the approvals check**

Merges can get blocked when a repository requires the check without a policy that applies to it. Two kinds of repository are suitable: one with a root policy file (`.claude/approvals.yml`) on its default branch, and one matched by a rule in the organization policy. In those, an admin turns on GitHub's required status checks for the default branch and every gated branch, then picks the Claude app that reported the check as its source. The check to add is named **Claude Approvals**.